A Deprecated feature can still be part of the Model Context Protocol specification long after its earliest removal point has passed. Reaching that point only makes the feature eligible to go, and the deletion itself waits for a decision by MCP's Core Maintainers. Implementers should therefore read the minimum deprecation window defined in SEP-2596 (created 2026-04-17) as the shortest time a feature stays Deprecated, with no automatic removal at its end.